Before Claude can follow a custom skill's instructions, the skill has to be named and described. That metadata sits at the very top of the instruction file as YAML frontmatter, ahead of any markdown. Two fields are needed, both strings and neither optional: `name` identifies the skill, and `description` tells Claude what it does and when to use it. The instructions come after the frontmatter, and the file that holds both parts is `SKILL.md`.

```markdown
---
name: brand-guidelines
description: Apply Acme Corp brand guidelines to presentations and documents, including official colors, fonts, and logo usage.
---
Use these guidelines whenever you produce a document or deck for Acme.
```